# Questions and answers: Claude API cost levers that can backfire

**Should a long policy manual move out of the system prompt?**
Putting a large reference document behind a tool or skill avoids sending it in every prompt. It is a poor fit when each call needs most of the document, or when the eval misses cases that depend on rules the model has to go looking for. In the Claude Cookbook cost-optimization guide (August 2026), Sonnet at medium effort scored 9/10 in both trials with the manual behind a `read_manual` tool, against 10/10 with an explicit cache breakpoint.

**Does tool search always save money?**
Tool search with `defer_loading` helps when schemas are many or heavy. Under roughly 10K schema tokens, the search step is overhead. The guide's schemas totaled a few hundred tokens, and deferral raised cost from about $0.050 to about $0.054 per task.

**When is a subagent worthwhile?**
A subagent handles one self-contained step with bulky intermediates, optionally on a cheaper model. Avoid it when the deciding model needs that intermediate context to judge well. The guide's Haiku subagents with a Sonnet decider missed one claim in each trial.

**Can a cheap model plus the advisor tool replace a stronger model?**
The advisor tool lets a cheaper driver model consult a stronger one. It fits workloads of mostly routine cases with a few hard ones. With no cheap signal to gate the consult, the driver has to spot the hard cases itself, and the arrangement works poorly.

**Is there tooling to pick among these levers?**
Claude Code has the `/claude-api` skill, which carries current Claude API documentation and can wire levers into your code. Run `/claude-api cost-optimize` to profile spend and receive proposals one change at a time.